**From server URL to Claude sandbox origin in one command**

Given your MCP server's URL, a Node one-liner can hash it with SHA-256, keep the first 32 hex characters, and add `.claudemcpcontent.com`:

```shell
node -e 'const yourServerUrl = "https://example.com/mcp"; console.log(require("crypto").createHash("sha256").update(yourServerUrl).digest("hex").slice(0,32) + ".claudemcpcontent.com")'
```

Set `yourServerUrl` to your own URL in place of the example. The printed string is the sandbox origin for your MCP App (your server's interactive UI) in Claude. Put it in `Resource._meta.ui.domain`, on the content item that your `resources/read` handler returns.